**Q: I want my Claude Managed Agents session to stop at twenty-five dollars, so I'm about to pass `"amount": "25"`. And do workflow runs need their own limit?**

Don't pass "25", because the amount is a string in cents and that value would mean 25 cents. For a $25.00 cap, use "2500". Likewise, "500" is $5. In Python, the `budget` argument of `client.beta.sessions.create` (beta) looks like this:

```python
session = client.beta.sessions.create(
    agent=agent.id, environment_id=env.id,
    budget={"type": "limit", "max_list_cost": {"amount": "2500", "currency": "USD"}},
)
```

On your second question, the session's cap already includes workflow runs. If the agent has dynamic workflows enabled and starts a run to read many sources in parallel, that cost counts toward the same $25.00.